# Decision guide: what to do when a Claude Code session is getting full

Claude Code compacts automatically as context fills, replacing the conversation with a structured summary. You can act before that happens. Pick the option that matches what you are about to do.

**You are switching to unrelated work.** Run `/clear`. Leftover conversation crowds out the files the next job needs, and it costs tokens on every message you send.

**You are about to start a long new task that builds on this conversation.** Run `/compact` with instructions first, for example `/compact focus on the auth bug fix`. The summary then keeps what you named, not what the automatic pass guesses is important.

**Only one stretch of the conversation needs to shrink.** Run `/rewind`, select a message, and choose either **Summarize from here** or **Summarize up to here**. This compacts part of the conversation instead of all of it.

**The next step involves reading many large files.** Send the research to a subagent, which works in a separate context window. The file contents stay there, and only a summary and a small metadata trailer come back to your session.

**The task needs more room, not a smaller conversation.** Choose a model with a 1 million token context window. The models that support it are Fable models, Sonnet 5 and later, Haiku 5.5, Opus 4.6 and later, and Sonnet 4.6. Whether you can use the larger window depends on your plan, and model variants marked `[1m]` can be selected for it.